Midway through setting up a contract review assistant, a paralegal sees three different symbols beside her team's tools and wants to know which ones need her attention.

In Anthropic's Commercial Counsel plugin (`commercial-legal`, in anthropics/claude-for-legal), the cold-start-interview skill has Claude report every integration in one of three states:

- ✓ means connected and tested.
- ⚪ means configured but not verified. Claude uses it when the connection can't be probed, and adds a one-line how-to for confirming it in her MCP settings.
- ✗ means not found. The line names the manual alternative the feature falls back to and explains how to connect.

A ✗ does not have to be fixed during setup. If she connects DocuSign, for example, a month later, she can refresh the report with:

```
/commercial-legal:cold-start-interview --check-integrations
```

That option re-runs the integration check without repeating the interview.